Robotics researchers at a university lab are building an agent that plans test runs for a mechanical arm. They want to decide for themselves what happens between one model call and the next, and they would rather write extra code than give up a say in the design.

Among the three ways to build with Claude, the Messages API gives them the most control. That control comes with work. The lab writes the agent loop itself, meaning the code that calls Claude, acts on the result and continues, and it runs its own tools and infrastructure.

The other two paths take some of this away: the Claude Agent SDK provides the loop and tool execution in a process the developer operates, and Claude Managed Agents has Anthropic host the loop, tool execution and runtime. Because control is the lab's top priority, it chooses the Messages API and plans the engineering time.